# Access review checklist for Workload Identity Federation rules

Use this list when auditing the federation rules in an Anthropic organization. Each rule mints Claude API access tokens for a target service account.

**For every rule**

- Record its `oauth_scope`. No token minted under the rule can exceed it.
- Record the service account's `organization_role`, either `developer` or `admin`. The role controls which scopes the rule can grant.
- Treat the effective permissions as the overlap of scope and role. An `admin` account behind a `workspace:developer` rule reaches only the Claude API in that rule's workspace.

**For `org:admin` rules**

- The target service account must have `organization_role=admin`.
- Tokens get full Admin API access, such as organization members, invites, workspaces and API keys, apart from a few requests.
- Those tokens can create or modify only rules scoped to `workspace:developer` or `workspace:inference`. They cannot update an issuer that backs a rule with any other scope.

**For `flagged_messages:read` rules**

- Tokens can call the Safety Cases API endpoint that reads a flagged message from any workspace in the organization.
- The service account needs the `admin` organization role.
- An organization admin must create the rule in the Claude Console. Editing it, or changing its issuer's signing keys, is also limited to organization admins.

**For `workspace:manage_tunnels` rules**

- Tokens can use the MCP tunnels API to create, list, get and archive tunnels, and to register and archive CA certificates.
- They can also reveal and rotate the tunnel token.
- A rule created from the Claude Console's create-tunnel modal window has this scope locked in.